An in-house counsel at a hardware manufacturer hears from a colleague about a developer conference talk on using AI for invention protection work. She missed the event and wants to know what the talk was called and whether she can still see it.

The talk was "Where code meets court: AI at the legal-technical frontier", a session at Code w/ Claude 2026. Its subject was the application of AI to patent law, a field that the session description presents as needing both legal research and technical understanding.

A recording is available on claude.com. She can open the session page at https://claude.com/code-with-claude/session/ldn-ext-where-code-meets-court-ai-at-the-legal-technical-frontier and use the "Watch recording" option there.